**Mobile and desktop applications**, on the **Authentication** page of the Microsoft Entra app, is the platform that holds the redirect URIs for the Microsoft 365 connector for Claude Desktop in Claude for Government. It is the Windows, UWP, and Console card, not the iOS/macOS card and not **Web**. Three URIs go there, with `APPLICATION_CLIENT_ID` replaced by the **Application (client) ID** from the Overview page:

```text
http://localhost
ms-appx-web://Microsoft.AAD.BrokerPlugin/APPLICATION_CLIENT_ID
msauth.com.anthropic.claudefordesktop://auth
```